**Q: I have a fuzzy feature idea and I'm bad at writing specs. I always forget half the edge cases. Could Claude Code ask me the questions instead of the other way around?**

Yes. You can draft a spec by interview: state what you want to build, tell Claude Code to interview you, name the topics to cover, and say where the finished spec should go. The Claude Code prompt library gives this example:

```
I want to build per-workspace rate limits. interview me about implementation, UX, edge cases, and tradeoffs until we have covered everything, then write the spec to SPEC.md
```

The prompt lists four areas (implementation, UX, edge cases, and tradeoffs), asks for the questions to continue until everything is covered, and ends with the spec written to `SPEC.md`. Put your own feature in place of per-workspace rate limits.